**Code review: a guessed beta name in a Python call to the Claude API**

The change under review tries to turn on the context editing beta with the Anthropic Python SDK. The `betas` parameter lists experimental features to enable, and the SDK sends those names in the `anthropic-beta` header.

```python
client = Anthropic()

response = client.beta.messages.create(
    model="claude-opus-5-6",
    max_tokens=1024,
    messages=[{"role": "user", "content": "Hello, Claude"}],
    betas=["context-editing-2025-06-27"],  # wrong: a guessed name
)
```

**Comment 1, blocking.** The string in `betas` was assembled by hand. It has the usual shape of a Claude API beta name, `feature-name-YYYY-MM-DD`, but having the right shape is not enough. That pattern is only what names typically look like, so the value must be copied exactly from the feature's documentation. For context editing the documented name is `context-management-2025-06-27`.

**Comment 2.** An invalid beta name is not silently skipped. The Claude API rejects the request with a `400` response whose error type is `invalid_request_error`, so a typo in this list stops the call from succeeding.

**Comment 3.** A note in the pull request proposed bumping the date suffix whenever the service is redeployed. Please drop that idea. The date marks when the beta was released and is part of the name, so it has no link to our deployment calendar.

Corrected call:

```python
client = Anthropic()

response = client.beta.messages.create(
    model="claude-opus-5-6",
    max_tokens=1024,
    messages=[{"role": "user", "content": "Hello, Claude"}],
    betas=["context-management-2025-06-27"],
)

print(response.content)
```